**True or False: Six Claims About Claude Context Editing**

Context editing is the Claude Platform feature that clears chosen content, such as old tool results or earlier thinking blocks, from a growing conversation. Judge each claim before reading the answer.

**1. "It is the first thing to reach for when conversations get long."**
False. Server-side compaction is the recommended strategy for most use cases. Context editing serves scenarios that need finer control over what is cleared.

**2. "The newest models have it out of beta."**
False. It is available for all models through the Messages API, and its status is beta on every one.

**3. "Only the Claude API offers it."**
False. The Messages API also provides it in beta on Microsoft Foundry, Claude Platform on AWS, Amazon Bedrock, Amazon Bedrock (bedrock-runtime), and Claude Models on Google Cloud in both the Anthropic managed and Google managed forms.

**4. "It is eligible for both zero data retention and HIPAA."**
False. Zero data retention (ZDR) eligibility holds, though restrictions apply to Covered Models. HIPAA eligibility does not.

**5. "Edits take effect in real time."**
True. Tool use clearing and thinking clearing are both applied in real time. The data handling terms in answer 4 attach to requests sent to `/v1/messages` with `context_management`.

**6. "It has no bearing on prompt caching."**
False. Prompt caching stores prompt prefixes to cut cost and latency, and context editing interacts with that cache. An application that uses both should account for the interaction.